**A check on `status` alone confuses two results**

The immediate answer to a slow tool call and a later update with partial output look alike in one respect: each is a `tool_result` block whose `status` is `"running"`. Code that adds progress updates to the sample Python async loop for the Claude Messages API needs some other way to separate them. That distinction belongs in `add_results`, which also has to apply the rules for a response left out of `messages`.